The `"refusal"` value of `stop_reason` tells a Claude API caller that the request was declined, and it also affects the bill. Starting June 2, 2026, the Claude API stopped charging for a request that returned this stop reason without Claude having generated any output. That condition is part of the rule: the waiver was stated for refusals with no output. The launch of Claude Fable 5 on June 9, 2026 repeated it for that model, where a request refused before any output is generated is not billed.